**Our editors have to check Claude's summaries, and they can't tell where any given statement came from. How do we make that checkable?**

Have Claude cite quotes and sources for each of its claims. That makes the response auditable: an editor can compare a statement with the passage cited for it. Citation is also one of the basic strategies for reducing hallucinations, meaning text that is factually incorrect or inconsistent with the given context. Write the requirement into your prompt and apply it to every claim. A related option runs after generation: ask Claude to find a supporting quote for each claim it made and to retract any claim for which it can't find one. Critical information still needs validation, because citing reduces hallucinations without eliminating them.